**Custom tool: definition and division of work**

"Custom tool" is the Claude Managed Agents (beta) term for an operation that you define and your application executes. It corresponds to a user-defined client tool in the Messages API. You describe the available operation and what it returns, and Claude chooses when and how to call it. Claude never executes the tool. A call arrives during the session as a structured request, your code carries out the operation, and you send the result back to the session so the task can continue.